`anthropic-version` is the HTTP request header that handles versioning for the Claude Enterprise Analytics API, the API that gives Claude Enterprise organizations their engagement, adoption, and cost data. Send it each time you call the API, whether the request is for user activity, project usage, or a cost report. Its value is one of the available versions that Anthropic lists on its API versions page.